A Claude Security plugin scan in Claude Code does not execute the repository's code. No tests are run, no exploit is fired and no proof-of-concept is validated, so every finding is derived from reading. The plugin's report spec tells the writer of CLAUDE-SECURITY-RESULTS.md never to claim that something ran when it did not, and to say that findings come from reading instead of implying a demonstration.